**Q: If I switch agent tools later, do I have to rewrite my skills?**

Not if the new tool is skills-compatible. Cross-product reuse is a benefit of Agent Skills: you build a skill once and use it across any agent that supports the format. A large number of AI tools and agentic clients support it, and the Client Showcase on the Agent Skills site lets you explore some of them. The condition to check is compatibility, since reuse applies to skills-compatible agents. The skill itself is a portable folder built around a `SKILL.md` file, which is what you carry from one product to the next.